A records analyst reviewing Claude app conversations notices that in one chat the assistant built a spreadsheet for the user with a tool. Before deciding what to do with it, she wants its name, its type and its size.

The Claude Compliance API has an endpoint for this, called "Get Claude-generated file metadata". It describes a file that the assistant created via tool use. She sends a GET request with the file's id in the path:

```
GET /v1/compliance/apps/chats/generated-files/{claude_gen_file_id}
```

The reply is a JSON object of descriptive fields, including `filename`, `mime_type` and `size_bytes`. The type and size are given when available and can be null. The endpoint returns information about the file only. The bytes themselves come from the sibling `/content` endpoint.